**`previous_message_not_found`, requests seconds apart, `diagnostics` sent on both. What else could it be?**

Check the workspace. Cache diagnostics, which compares a Messages API request with the one behind `previous_message_id`, requires the previous request to have run in the same organization and workspace. If it ran elsewhere, the result is `previous_message_not_found`, because stored fingerprints are scoped to your organization and workspace.

The way to verify depends on the platform:

- **Claude API:** compare the `anthropic-workspace-id` response header on the two responses.
- **Claude Models on Google Cloud (Anthropic managed):** compare the workspace ID in the two request URLs.

If the values differ, repeat the comparison with both requests in one workspace. This result says nothing about whether your prompt changed.